**What data about our own Claude Console members stays outside the key we manage?**

Two kinds involve them directly. With customer-managed encryption keys (CMEK) on Claude Platform, account data for users in your organization is encrypted with Anthropic's key, and it includes names, email addresses, and profile pictures. Claude Console feedback is treated the same way: the ratings and comments that members choose to send with the **Feedback** option are under Anthropic's key, not yours. Some features outside your key can be turned off in **Settings**, but Feedback is not among them, since no setting turns it off. Sending it is each member's choice, so tell them which key applies.